**Traceability for Agent Skills: from the repository to the deployment**

An Agent Skill is stored as a directory containing a `SKILL.md` file and any bundled files, such as scripts or reference material. That layout maps naturally onto one Git-tracked folder, and an enterprise should treat the Git copy as the single source of truth for the Skill's source files. The rule carries extra weight when the same custom Skill is deployed to the Claude API, claude.ai and Claude Code, since uploads to those surfaces do not sync with one another.

Source control contributes three things. History tracking records how a Skill has changed over time. Pull requests provide a place for code review. Rollback capability lets the organization return to an earlier state of the directory.

Two further controls cover questions that an ordinary commit history leaves open.

The first question concerns provenance, meaning where a Skill came from. Using signed commits in the Skill repository ensures provenance.

The second concerns integrity, meaning whether the files being deployed are the files that were reviewed. The control here is a checksum. After a Skill passes review, the team computes its checksum, and at deployment time the team verifies it.

Consider a Skill named `updating-crm-records`. Its folder is changed through a pull request made of signed commits, a reviewer approves it, and a checksum of the reviewed directory is saved. Suppose someone then edits a bundled script in a local copy before uploading through the Skills API. Verification at deployment time would show that the checksum no longer matches, which tells the team that the upload candidate differs from what the reviewer approved.